**Worked example: a bug report handled with Claude Code in Slack**

This hypothetical case traces the Claude Code and Slack integration as Anthropic described it on December 8, 2025, when it was in beta as a research preview.

A support engineer posts in a team channel that a form fails on submit. A developer replies in the thread with steps that reproduce the error, then tags @Claude and asks for a fix. That tag is the trigger: when a bug report appears or a teammate needs a code fix, tagging Claude in Slack automatically starts a Claude Code session from the surrounding context.

Claude reads recent channel and thread messages, which here include the report and the reproduction steps, and passes them into the session. Suppose the developer has authenticated three repositories to Claude Code on the web. Claude uses the Slack context to pick which of the three the task should run on.

While the session runs, status updates from Claude appear in the thread. At completion, the developer finds a link to the full session for reviewing the changes and a direct link for opening a pull request.

The case touches two of the three uses Anthropic named. It is bug investigation and fixing, done as soon as the bug is reported, and it is collaborative debugging, in which context from team discussion, such as error reproductions or user reports, informs Claude's approach. The third use, quick code reviews and modifications, would apply if the developer had asked Claude to implement a small feature or refactor code based on team feedback.